Between a custom token provider and Application Default Credentials sits a middle choice for Claude Models on Google Cloud (Anthropic managed): giving the SDK client a Google credentials object at creation. A token provider, if also passed, takes priority, and Go has no such option. In Python, where `creds` is your object:

```python
from anthropic import AnthropicGoogleCloud

client = AnthropicGoogleCloud(credentials=creds)
```

Other languages call it `googleAuth` (TypeScript), `google_credentials` (Ruby), `googleCredentials` (PHP), `.googleCredentials()` (Java), `.auth(credentials)` (Rust), and `GoogleCloudClientOptions.GoogleCredential` (C#).